**Which role does the compaction summary get when I rebuild my message list in Python? I've been inserting it as a `user` message.**

Use `assistant`. In the Anthropic Python SDK pattern for keep-tail compaction, a Claude API beta (`compact-2026-09-04`) that summarizes older turns and keeps recent ones verbatim, the swap looks like this:

```python
if summary.stop_reason == "compaction":
    history = [{"role": "assistant", "content": summary.content}, *recent]
```

`summary` is the response to the compaction request, and `recent` is the list of messages you held back from it. The summary's content becomes an `assistant` message placed ahead of those kept messages. Keep the condition too: the history is replaced only when the stop reason is `"compaction"`, and otherwise it stays as it was.